At the end of each client engagement, a translation bureau clears working files out of its Claude projects. Hannah, the office manager, ticks them off on paper and sometimes discovers later that a file is still there.

Her developer can separate the two outcomes with the Compliance API activity feed, `GET /v1/compliance/activities`. A file that was deleted from a Claude project produces `claude_project_file_deleted` (object `ClaudeProjectFileDeleted`), with the required `claude_file_id` and the required `claude_project_id` of the project it was deleted from. A request to delete a file that failed produces `claude_project_file_deletion_failed` (object `ClaudeProjectFileDeletionFailed`). Because `activity_types[]` is an array, one filter can hold both types:

```
GET /v1/compliance/activities?activity_types[]=claude_project_file_deleted&activity_types[]=claude_project_file_deletion_failed
```

On the failure record, `claude_file_id` is optional and nullable, unlike on the success record. The `activity_types[]` filter cannot be combined with `exclude_activity_types[]`.